**Any downside to switching on everything at once in the Claude Agent SDK? CLAUDE.md, skills, subagents, hooks, MCP servers, the lot. Seems free.**

There is a cost: every extension feature you enable adds to your agent's context window. Features also load in different ways. A project `CLAUDE.md` goes into context at session start when `settingSources` includes `"project"`. Skills send only their descriptions at startup and load full content when relevant.

You can limit what loads. Pass an explicit `settingSources` list (`setting_sources` in Python) to opt in to specific sources, or an empty list to disable user, project, and local settings. The "Extend Claude Code" guide covers per-feature context costs and how the features layer together.